Two details are easy to miss when taking `speed: "fast"` off an agent that runs on Claude Opus 4.8. The replacement `model` object, sent without `speed`, has to restate the settings that should carry over. The result is also a new agent version, and using it calls for the same changes as a model retirement does. This procedure belongs to Claude Managed Agents, where each such agent needed an update once fast mode for Claude Opus 4.8 was removed on November 30, 2026.